Someone who wants translation checked by people while working in Claude can find a plugin for that purpose in the Claude marketplace. The plugin is LILT, listed as offering "high-quality translation with human verification." To start using it, a person opens the LILT listing page in the marketplace and selects "Add to Claude."